**Q: I'm setting tool rules for a managed MCP server in the Enterprise Admin Console. How do I get the server's tool list in there without typing it?**

Copy it from the app, using Claude Desktop 20.10192.0 or later:

1. Save the server's entry in the console, restart Claude Desktop, and sign in to the server if required.
2. Open the server's page under **Plugins** in Claude Desktop and click **Copy tools**.
3. Back in the console, go to the **Connectors** page under **Desktop 3P**, open the entry, and paste into the box under **Tool permissions**.
4. Choose a rule per tool or group, then click **Save changes**.

The console's list reflects the tools at the time of copying, so repeat the copy whenever the server's tools change.